Support staff who watch or help a customer during Zoom co-browsing are identified by a `role_type` of 2. Their side is set up either as an iframe delivered by CDN or with npm, but npm is an option for them solely under BYOP (Bring Your Own PIN) mode. The zoom-cobrowse-sdk reference skill in Anthropic's knowledge-work-plugins repository calls this the agent role of the Zoom Cobrowse SDK.